A shipyard's developer generated typed models for claude.ai chat messages from one sample response, marking the attachment fields as plain lists. Validation now rejects real messages that arrive with `"artifacts": null`.

A message from the Compliance API's Get chat messages endpoint (Claude Enterprise organizations only) carries its text content and, when present, three kinds of attachment. Uploaded files appear in `files`, typically on user messages. Tool-generated files appear in `generated_files`, and artifacts that the assistant produced or updated appear in `artifacts`, typically on assistant messages. Any of the three arrays can be `null`. Anthropic's example response leaves the `null` ones out, so a model built from it misses the case. Normalizing in Python before validation fixes it:

```python
for msg in chat["chat_messages"]:
    for key in ("files", "generated_files", "artifacts"):
        msg[key] = msg.get(key) or []
```

Because "typically" is not "always", the code checks all three arrays on both roles.